**An optional tool parameter is supposed to be mirrored into a header, but the caller passed `null`. I figured I'd send the text "null" or an empty header. Which is right for MCP?**

Neither; leave the header out. In MCP's Streamable HTTP transport (protocol version 2026-07-28), a tool parameter annotated with `x-mcp-header` is mirrored into an `Mcp-Param-{Name}` header only when it has a value. Two cases count as having none: the value is `null`, or the parameter doesn't appear in the call's arguments at all. For both, the client MUST omit the header, and the server MUST NOT expect it. If you also write the server side, its validation shouldn't treat the absent header as a failure in these two cases.